Claude's text editor tool is a client-side tool: it runs in the developer's own environment. Claude expresses each command as a `tool_use` content block in the Messages API response. The developer's application then does the real work, reading the file, listing the directory or making the edit, and sends the result back to Claude so that the conversation can continue.